**Q: I've avoided putting scripts in my Claude Code skills because I figured Claude would read the whole script into context. Am I wrong?**

That worry doesn't apply here. When a script sits in a skill's folder, Claude executes it instead of loading its contents into context. So a skill can ship with its own tooling. A verification skill, which checks Claude's finished changes, could include a `check.sh` that runs all the gates (the checks a change has to pass):

```
SKILL.md
check.sh
```

In that layout, `SKILL.md` describes what to do and stays lean, and `check.sh` is the tool that Claude runs.